Yuki is editing the configuration profile for Claude Desktop's move from a cloud provider to Claude Enterprise. She has dealt with the connection keys and now faces a long list of others, unsure which to delete.

Three rules hold for both migration options, whether everyone moves or each user can switch:

1. Remove `requireCoworkFullVmSandbox`. Claude Enterprise applies it when it is `true`, and the migration waits until it is removed. An organization that needs tasks to run only in the VM sandbox should ask its Anthropic account team before migrating.
2. Check the `allowedWorkspaceFolders` list before keeping it or copying it from a bootstrap server, since it limits which folders migrate.
3. Leave the other keys in place.

One default is worth Yuki's attention: in Claude Enterprise, the desktop extensions feature is on unless `isDesktopExtensionEnabled` is set to `false`.